**I've got a `memver_...` ID from our audit log. How do I read what the memory said at that moment?**

Retrieve that version directly. A `memver_...` ID identifies a memory version, the immutable snapshot that a Claude Managed Agents memory store (public beta) records whenever a memory changes. The Python SDK call takes the version ID first and the store ID as the keyword `memory_store_id`:

```python
version = client.beta.memory_stores.memory_versions.retrieve(
    version_id, memory_store_id=store.id
)
print(version.content)
```

The text as of that snapshot is in `version.content`. Note the resource name: `memory_versions.retrieve` fetches a historical snapshot, whereas `memories.retrieve` takes a memory ID and returns only the current head.